**I'm new to the legal world. What's the actual pain point a tool like GC AI is trying to fix for company lawyers?**

Anthropic's case study on GC AI, a Claude-powered platform for in-house legal teams, calls it a persistent ratio problem. At midsize and enterprise companies, each in-house lawyer supports dozens of internal stakeholders, and those people all have competing deadlines. The load is heavier than it looks, because even a straightforward question can take hours of research and writing before the lawyer has a useful answer to give. One example shows how lopsided the ratio can get: at one company, a solo lawyer using GC AI supports $8 billion in revenue.